`BetaPluginMarketplace` is the object returned by the Update Plugin Marketplace endpoint (`POST /v1/organizations/plugin_marketplaces/{marketplace_id}`) of the Claude API's Plugins API, available to Claude Enterprise organizations only. It describes the plugin marketplace, including its `default_installation_preference`. An example 200 response, with an organization as `owner` and `type` set to `"plugin_marketplace"`, looks like this:

```json
{
  "id": "marketplace_01HxQ3v9KpZ2mTn8RwLc4Ys7",
  "created_at": "2026-03-14T09:26:53.589793Z",
  "default_installation_preference": "auto_install",
  "last_sync_ended_at": "2026-03-14T09:26:53.589793Z",
  "last_sync_read_sha": "9fceb02d0ae598e95dc970b74767f19372d61af8",
  "name": "engineering-tools",
  "owner": {
    "type": "organization"
  },
  "source": "directory",
  "sync_status": "success",
  "type": "plugin_marketplace"
}
```